**Verification Portal: linking cloud accounts for CVP**

The Verification Portal is where an organization links its cloud accounts in order to use Cyber Verification Program (CVP) access to Claude on a cloud provider. Each cloud account is linked there: an AWS account, a Google Cloud project, or an Azure subscription. Using the portal requires an Anthropic account, and that requirement holds even for an organization that works only through a cloud provider. The Cyber Verification Program article gives the linking steps for each platform.